A note such as `"Aggregated: ETH (eth) + ETH (arb)"` on a TRES-versus-DeBank comparison row signals that TRES balances from several chains were combined. That happens under one condition: DeBank lists fewer entries for the symbol than TRES does, possibly because DeBank merged some bridged token balances. Otherwise native tokens are compared chain by chain. The `tres-asset-balance-validation` skill in the TRES Finance plugin for Claude Code treats this aggregation as a last resort.